Halfway through a feature for Anthropic's C# SDK (anthropics/anthropic-sdk-csharp), a contributor learns that a method she calls isn't available on netstandard2.0, one of the frameworks the libraries target alongside modern .NET. Leaving the feature out for that target would be quick.

The repository's CLAUDE.md rules that out, because behaviour should be the same on every target. When an API is missing on netstandard2.0, she has two options rather than compiling the behaviour out on one target. She can use an equivalent that exists everywhere, or she can add an internal shim, a small stand-in for the missing API. The guide lists three files with such shims: `src/Anthropic/Shims.cs`, `src/Anthropic/Core/HttpContentExtensions.cs` and `src/Anthropic.Bedrock/LocalShims.cs`.